**I heard that when you drop Claude's response, you overwrite the async call's previous result with the new one alone. Is that also right when the previous one was a progress update?**

Not in that case, because the update's output would be lost. A progress update is a late `tool_result` with status `running`. If you left Claude's response out of `messages` and the last `user` message holds such an update, replace it with one block that combines the output of both results. Use the `status` of the new result, whether running or final.

Phrases like "so far" can remain in the merged text, since the Claude API tells Claude a late result's `status`. Replacing with the new result alone is the rule for a call's first running result when the new result is final.